**Troubleshooting: IP rules for Claude-Agent traffic**

Claude-Agent traffic is sent by Anthropic-hosted browsers that a Claude agent drives to complete a user's task. It is marked by the `Claude-Agent` token in the User-Agent header. The entries below cover problems that website owners can meet when verifying where it comes from.

**Symptom: an allow rule that used to work now rejects requests carrying the token.**
Check how the rule got its addresses. Genuine traffic originates from the IP addresses published at https://claude.com/.well-known/sail, listed under Claude-Agent, and those addresses may change over time. A list copied by hand can fall behind. Anthropic's recommendation is to update your rules from that file automatically and to avoid hardcoding the addresses. Compare the rejected address with the current file, then replace the fixed list with an automatic refresh.

**Symptom: requests show `Claude-Agent`, but their addresses are absent from the current file.**
Do not conclude that these requests are genuine. The User-Agent header is text that any client can send, so its presence does not establish that Anthropic's infrastructure is the origin. A request counts as verified only when it came from one of the listed IP addresses.

**Symptom: your code no longer reads the published file correctly, or you are unsure how to read it.**
Consult draft-kelley-webbotauth-sail-00. It gives the technical details of the publication format and the considerations around using it. That document is not yet a standard and may evolve over time, so recheck your parsing against it when the refresh job starts to fail.